Examining the response headers or status code of a Claude API call in Go does not mean giving up the parsed result. The Anthropic Go SDK can fill a variable declared as `var response *http.Response` while `client.Messages.New` returns its message as usual. After the call, `response.Header` and `response.StatusCode` are readable. The request option that does this is `option.WithResponseInto`, used as in `client.Messages.New(ctx, params, option.WithResponseInto(&response))`.